An app that does custom processing, applies effects or records video with the Zoom Video SDK for Windows fits the advanced route, which subscribes a delegate through `IZoomVideoSDKRawDataPipe::subscribe(delegate)` and is called the Raw Data Pipe. A standard app, or one after the best quality, instead passes a window handle to `IZoomVideoSDKCanvas::subscribeWithView(HWND)`. That second route is the Canvas API, and it is the one of the two rendering approaches that the partner-built Zoom plugin's reference in anthropics/knowledge-work-plugins recommends.